**Artifact id in List Code Artifacts**

`id`, on each object in the `data` array of List Code Artifacts (`GET /v1/compliance/apps/code/artifacts`), is the Artifact's identifier in Anthropic's Compliance API. It is a tagged ID, a string that begins with a prefix. In the sample response the prefix is `cart_`:

```json
"id": "cart_01Tu9VwXyZaBcDeFgHiJkLmN"
```

The endpoint sorts its results by this identifier and not by creation time, so an Artifact published during an export can land before the cursor and be omitted.